**Q: I need to add a hostname to our Claude Enterprise MCP tunnel, and we issue our own server cert. Do I have to restart the proxy to get a new cert in?**

The proxy loads a new certificate with no restart. Adding a hostname uses the same renewal procedure that you run before the certificate expires:

1. From your certificate authority (CA), issue a new `tls.crt` and `tls.key` that meet the server certificate requirements.
2. Check the new certificate, and continue only if it passes.
3. Write both files to each install of the tunnel.
4. Confirm that the proxy loaded them by reading the `mcp-proxy` log on each install.

One exception applies to step 4 on Helm: if the pods are in `Init`, delete them so that they restart, and skip the log check.